Keeping a Bedrock bearer token out of client code is possible because the Anthropic SDK can pick it up from the environment. A bearer token replaces AWS credentials for Claude calls on Amazon Bedrock's `bedrock-runtime` endpoint, and one option is to hand it to the client, as with `apiKey` in TypeScript's `new AnthropicBedrock({ apiKey: "your-bearer-token", awsRegion: "us-west-2" })`. The alternative applies when the SDK resolves credentials from the environment, where it looks at the variable `AWS_BEARER_TOKEN_BEDROCK`.